Webhooks for Claude Managed Agents grew to cover two more resources on July 22, 2026: environments and memory stores. The release added four event types under `environment.*` and three under `memory_store.*`, all describing lifecycle changes. An application that receives these webhooks learns of such a change when the event arrives and can react to it, with no polling loop to maintain.